Fixing a rejected request by deletion has a cost: Claude works only from what remains. Imagine a data import whose row count arrived after the async call had already received its final result. The Claude Messages API refuses that extra `tool_result`, and once it is dropped Claude doesn't learn the count. A later tool call is the route for delivering it, for example a call to a tool that reports the import's status. Output removed from beside `tool_reference` blocks can travel the same way.